An IT administrator, Helena, gets a ticket: a developer's agent keeps pausing for permission although he listed the tools it may use. The agent runs on the Claude Agent SDK and uses Agent Skills, which are instruction packages stored as `SKILL.md` files.

In SDK sessions there are two places to pre-approve tools for a project or personal skill. One is the `allowed-tools` field in the skill's frontmatter. The other is the query configuration, through `allowedTools` in TypeScript or `allowed_tools` in Python. Helena then checks her organization's managed settings, because Claude Code ignores both mechanisms when `allowManagedPermissionRulesOnly` is set there. If that setting is on, neither of the developer's lists takes effect. She also asks where the skill came from, since skills synced from claude.ai follow their own frontmatter rules.